A copy editor is checking the front-page points of a Claude-drafted report on a newly covered software company. She wants to know what writing style Claude was told to follow so she can mark departures from it.

The instructions come from the report template in the initiating-coverage skill, in the equity-research plugin of Anthropic's anthropics/financial-services repository. For Page 1 bullets, it tells Claude to lead with numbers and quantification where possible, to use "vs." and not "versus", and to be specific and concrete. The template's sample bullet, about a company called Acme Health, shows quantified phrasing such as "95%+ net revenue retention" and "70% of current revenue comes from enterprise hospital systems". The editor can flag any spelled-out "versus", along with vague claims where a figure could have led.